**What the VPC Service Controls ingress rule for Claude Tag allows**

The VPC Service Controls ingress rule added for the Claude Tag BigQuery connector does one thing. It lets requests authenticated as the service account created for Claude cross the perimeter, and only to reach BigQuery in the project that the rule names. The rule gives the service account no access to data. The dataset roles granted to the account still decide which datasets Claude can read, so keep those grants narrow.